Noor is debugging a booking widget in a tab that was already open before her automation connected to it. She asks for the page's errors and warnings, gets nothing back, and wonders whether the page is clean.

The tool involved is `read_console`, part of the Claude Messages API browser toolset. It returns console output, meaning log entries, errors and warnings, with one line per entry. It covers only what accumulated since the driver attached to the tab and since the last read, so earlier messages are outside its window.

That limit matters in Noor's case. An empty result does not mean there was no traffic for a tab that predates the attach, and her tab does. The widget could have logged errors before the driver attached. The input takes an optional `tab_id`, a string or null.